A Rust program that calls `client.organization()` after a default install of Anthropic's `anthropic` crate will not find the method, and the same holds for `client.beta().organization()` and `client.beta().compliance()`. All three are the public beta SDK's routes to the Admin API, and they sit behind a Cargo feature that a plain `cargo add anthropic` leaves off. The feature is named `admin`.

```sh
cargo add anthropic --features admin
```